**Total beginner: on Claude Platform on AWS, is choosing storage a separate project from enabling Enterprise Frontier Safeguards?**

They belong to the same setup. On Claude Platform on AWS, you turn on Enterprise Frontier Safeguards (EFS, in beta) for a workspace and choose that workspace's storage and key as part of doing so. Claude Models on Google Cloud (Anthropic managed) follows the same pattern: enabling EFS for a workspace includes selecting its storage and key. Here the storage is a bucket that you create in your own cloud account, and the key is the encryption key that you create to encrypt that bucket.